**`client.organization.plugins.delete` and the `plugin_deleted` response**

`client.organization.plugins.delete` is the Python SDK call for `DELETE /v1/organizations/plugins/{plugin_id}` in the Claude Enterprise Plugins API, and it needs the `write:plugins` scope. It erases the plugin, every version and their files permanently, matching an administrator's delete in claude.ai. There is no undo, and versions cannot be deleted one at a time.

```python
deleted_plugin = client.organization.plugins.delete("plugin_01Hq3vX8kZcN2mB7pR4tY9wL")
print(f"plugin_id: {deleted_plugin.plugin_id}")
```

```json
{
  "type": "plugin_deleted",
  "plugin_id": "plugin_01Hq3vX8kZcN2mB7pR4tY9wL",
  "id": "plugin_01Hq3vX8kZcN2mB7pR4tY9wL"
}
```